`Client::new(key)` creates a Claude API client in the beta Anthropic Rust SDK from an API key that you pass explicitly. Its companion, `Client::from_env()`, takes no arguments and is the form to use wherever a zero-argument client is called for. With either constructor, build the client a single time and clone it for other uses.

```rust
use anthropic::Client;

let client = Client::from_env()?;
let second_handle = client.clone();
```